It looks like a chicken-and-egg problem to the engineer automating setup for a farm-equipment rental service: calls to Claude Platform on AWS carry the ID of a project space, yet her script's job is to create that space, so she has no ID to send.

The ID travels in the `anthropic-workspace-id` header on inference and resource requests. The Admin API workspace endpoints don't require that header. Create and list act on the organization as a whole. Get, update, and archive take the workspace ID, such as `wrkspc_01AbCdEf23GhIj`, in the URL path.

One choice in her script does need care: which regional endpoint it calls. A new workspace is bound to the AWS region of the endpoint used to create it, and can be accessed only through that region's endpoint. For a workspace in `us-west-2`, the create call goes to the `us-west-2` endpoint.